**Leftover field after migrating to adaptive thinking**

*Moved our shared request builder over to adaptive thinking, the mode where Claude skips thinking on requests it can answer directly. Every Claude API call now returns this:*

```text
thinking.adaptive.budget_tokens: Extra inputs are not permitted
```

*What did I miss?*

Your builder still attaches `budget_tokens` to the `thinking` object. Adaptive thinking takes no token budget at all, so the API rejects the field with a 400 `invalid_request_error`. Delete `budget_tokens` and set effort, which is the control for adaptive thinking: raise it for requests that need more reasoning and lower it for those that don't.

Choose the top-level effort before a conversation starts and keep it the same, because it is part of the cached prompt and a change can make cached content stop matching.